**Files API availability by model and API**

The Files API is available on every Claude model and works with both the Messages API and Managed Agents. The content blocks that can carry a `file_id`, the identifier returned at upload, depend on the API. A Messages request accepts it in a `document`, `image` or `container_upload` block. A `user.message` event in Managed Agents accepts it in an `image` or `document` block.